A head of engineering is told to block out time to set rules for when people get woken up and who gets called next, and asks how long it will take. In Anthropic's On-Call Kit (anthropics/oncall-kit), this is Phase 2, Interview, and it runs about 15 minutes. Claude asks only what can't be mined from past incidents: paging thresholds (with suggested values drawn from alert history), severity norms, routing, deploy windows, escalation owners, the escalation timeout and fallback, and the alert-rule install mode. The answers produce a completed `ONCALL.md`, the kit's policy file, which decides among other things what pages a human now and what waits for the morning log. The gate is a human signing off that policy, and the kit describes the file as worth reviewing in a pull request.